To get a Microsoft Entra ID token from the command line for use with Claude in Microsoft Foundry, a developer can run the following:

```bash
az account get-access-token
```

That command belongs to the Azure CLI, so the CLI has to be installed for it to work. Installing the Azure CLI is not a general requirement for calling Claude in Foundry; it is an optional prerequisite that serves this token-fetching purpose.